Version 1.x of the `anthropic` Python SDK merges custom HTTP headers case-insensitively. The merge covers four inputs: `default_headers`, `extra_headers`, `with_options(default_headers=...)` and the `ANTHROPIC_CUSTOM_HEADERS` environment variable. A name written as `X-Team` in one place and `x-team` in another counts as a single header. Projects moving up from 0.x usually have nothing to edit for this change. The two exceptions are code that relied on sending one header twice under different casings, and code that passes header values as `bytes`.